The designer swears she replaced the outdated logo weeks ago, and the file in the shared folder proves it. Yet a customer just emailed Rosa, who runs an online furniture shop, a screenshot of the product page showing the old one.

Exported files are one step removed from what customers see. After auditing the exports in Claude Cowork, Rosa can use Claude in Chrome, with which Claude opens the live pages and runs the same brand checks on what renders there. This catches cases where the file was fixed but the page still shows the old version. She lists the page addresses in a CSV file and asks:

```
For each high-confidence violation, open the live page listed in asset-urls.csv in Chrome and tell me whether the published version has the same issue or has already been corrected.
```